**Archive and delete requests against a session with an open run**

Archive and delete are the two Claude Managed Agents (beta) session requests that can cut short a dynamic workflow run, which is a job the agent has spread over several threads. With a run open, the outcome isn't fixed. The server might answer 400, and `error.details.error_code` can then be `"workflow_run_open"`. It might also accept the request and end the run. The refusal is possible whatever status the session reports, `idle` included. Hold both requests back for as long as you want the run's work.